A real-estate listings site has an agent that geocodes addresses through a third-party mapping API. In the prototype, the API key is pasted into a file that the agent's shell scripts read, and the developer wants something tidier before launch.

Claude Managed Agents handles API keys that a job uses as `environment_variable` credentials, collected in the auth step at session setup. The real key is substituted at egress, meaning at the point where a request leaves the sandbox. Inside the sandbox, the agent's scripts see only a placeholder.

One consequence matters when debugging: if the agent prints the variable from `bash`, the placeholder appears in place of the key, and that is the expected behavior. The mapping service's host still has to be reachable under the environment's networking choice, which under `limited` means listing it in `allowed_hosts`.